**Line placement of the `<claude-code-hint />` tag**

The `<claude-code-hint />` tag, which a CLI or SDK writes to stderr so that Claude Code prompts the user to install an official-marketplace plugin, must occupy its own line. Claude Code ignores a tag embedded mid-line. A correctly placed tag stands alone like this:

```text
<claude-code-hint v="1" type="plugin" value="example-cli@claude-plugins-official" />
```